**SCIM and role-based capabilities in Claude Enterprise**

SCIM, the directory sync between an identity provider (IdP) and Claude Enterprise, connects to role-based capabilities through two mechanisms that work together. IdP group-to-role mapping controls which built-in role a member gets when provisioned; it is set in the role mappings table at Organization settings > Organization and access. Group sync pulls IdP groups into Claude so they can be assigned to custom roles. Mapping IdP groups to "Custom" means new members' access is automatically governed by custom role capabilities.